**For a long-running agent loop on the Claude API, should I pick automatic caching or explicit breakpoints?**

Use both, where automatic caching is available for your model and platform. Put one explicit `cache_control` marker on the last block of the static system prefix, and add the top-level `cache_control` field for the growing conversation:

```json
{
  "cache_control": {"type": "ephemeral"},
  "system": [
    {"type": "text", "text": "<static system prompt>", "cache_control": {"type": "ephemeral"}}
  ],
  "messages": [...]
}
```

The explicit marker gives the expensive shared part a guaranteed point to read from cache, whatever happens later in `messages`. Tools render before the system prompt, so they're covered too. The automatic breakpoint meanwhile moves forward with the conversation tail without any bookkeeping.